Before a patent chart can be built in Anthropic's litigation-legal plugin, the user must provide a patent number and one or more asserted claims. From there, Claude is directed to break each asserted claim into its elements, mark disputed terms as needing construction, and apply a Markman order (a court's construction of claim terms) if one exists. The work can proceed as `--infringement`, `--invalidity` or `--review`. All three are sub-modes of `--patent`, one of the two modes of the `/claim-chart` skill.